**Study guide: at which level does each behavior of the Anthropic Ruby SDK live?**

Behaviors of the `anthropic` gem are easier to remember when sorted by scope, from the widest to the narrowest.

**The installed major version** fixes the Claude API version. Requests use whichever API version was current on the release of that major version, and an application adopts a new API version by upgrading to a new major version. SDK 2.0.0 is the first to use `2026-10-21`.

**The application** switches on tracing. When it registers an OpenTelemetry tracer provider, the SDK emits one span for every request that it sends.

**The client instance** holds the connections. Every `Anthropic::Client` has an HTTP connection pool of its own with a default size of 99, so in most settings the advice is to create the client once for each application. Threads may share that instance, as it is threadsafe. Forking is safe only at a moment when the client has no in-flight HTTP requests. The guarantee stops at the client: unless otherwise specified, the SDK's other classes do not lock their underlying data structure.

**The single request** carries its extras and bears its own waiting. `extra_query`, `extra_body` and `extra_headers`, given under `request_options:`, attach undocumented parameters. They override documented parameters that share a name, so only trusted input belongs in them. For an undocumented endpoint, `anthropic.request` accepts `method:`, `path:`, `query:`, `headers:` and `body:` while keeping authentication and retries. If all available pooled connections are checked out, a request queues for one, and the time in the queue is counted toward its timeout.